The worked paging example in the ONCALL.md template of Anthropic's On-Call Kit is written for a fictional webshop CI team, and real teams are told to replace every value. It illustrates two CI on-call principles. Its executed-test count row pages when the count drops >10% vs the last good build and is never exempt, because "a green pipeline running fewer tests is a coverage incident, not a quiet day". Its merge-wave exemption needs the latest trunk build to have finished green: absence of failures counts only on a finished build, and an unfinished green build proves nothing.